**I use `opusplan`, and long planning sessions seem to cost a bit more than they did. Any known reason?**

One change in Claude Code 2.1.326 could contribute. Automatic compaction in plan mode, the compaction Claude Code runs on a conversation by itself, was changed to use the model that is answering you. The changelog's example is your setup: with `opusplan`, Opus is the model answering in plan mode, so Opus now handles the automatic compaction too. The changelog says directly that this can cost more. It gives no figure for the difference, and the entry covers automatic compaction in plan mode specifically.